The Default Attack Surface Reduction stage in Anthropic's Claude Security plugin for Claude Code starts from a stated assumption about its target. According to the stage, heavily audited, high-quality codebases still ship code that is reachable by default but that nothing in a default install uses. Claude is instructed to assume the codebase under analysis contains such code too, regardless of the project's reputation.